A language tutoring app keeps notes about each learner for its agent. A signup service creates the container for those notes, a sync job edits them, and an admin job retires old containers. The developer wants three narrow roles.

Memory stores, which hold individual memories and their version history, have their own IAM actions on Claude Platform on AWS under the `aws-external-anthropic` prefix:

| Action | Route |
| --- | --- |
| `CreateMemoryStore` | `POST /v1/memory_stores` |
| `ListMemoryStores` | `GET /v1/memory_stores` |
| `UpdateMemoryStore` | `POST /v1/memory_stores/{id}`, memory writes, version redaction |
| `ArchiveMemoryStore` | `POST /v1/memory_stores/{id}/archive` |
| `DeleteMemoryStore` | `DELETE /v1/memory_stores/{id}` |

Signup gets `CreateMemoryStore`. The sync job gets `UpdateMemoryStore`. The admin job gets `ListMemoryStores` along with `ArchiveMemoryStore` or `DeleteMemoryStore`.